A freelance developer, Ines, tests her invoicing plugin with Claude Code's `claude plugin eval` and gets the warning "ended on an API error and scored 0 without grading". She knows a request failed with an HTTP error but not which run it hit or why.

The fix is to find each affected run's error, resolve the cause it reports, and run the suite again. Where the error appears depends on the output mode:

* **Without `--json`**, it is at the end of the run's progress line, after `error:`.
* **Under `--json`**, it is in the JSON result, at `cases[].arms.with[].error` for runs with the plugin or `cases[].arms.without[].error` for runs of the no-plugin baseline.

Ines runs this form in her pipeline:

```bash
claude plugin eval . --json
```

She therefore checks both paths, since baseline runs can end on an API error too.